Hannah interviewed nurses about a shift-planning tool, and she notices that her draft summary leans on the two conversations she remembers best. The other transcripts are scattered across her downloads and desktop.

A working folder in Claude Cowork addresses this. It is a single folder on her machine that Claude reads from and writes to. Hannah drags the raw transcripts, her discussion guide and the participant roster into one folder, then gives Claude access to it in the Claude desktop app. A folder for such a study might look like this:

```
Research / Onboarding-Study-Q2
  P01-transcript.txt
  P02-transcript.txt
  discussion-guide.pdf
```

The folder supplies the context, so every transcript is read and nothing depends on memory. When the synthesis is done, Claude writes the themed findings doc back into that same folder.